**Why Jamf launched its AI program**

Jamf's AI program, built on Claude Enterprise, began because skilled employees were spending significant hours on documentation, communications drafting, information synthesis and policy navigation. Leadership wanted a deliberate, governed program from day one rather than adoption that happened organically and inconsistently across departments. Melissa Dunham, Jamf's Senior Director of Information Technology, said the program was built around one central question: "What would our employees work on if the routine took care of itself?"